**How a government body or regulator reaches Anthropic**

A regulator or government authority that needs a direct line to Anthropic makes contact by email. The address to use appears in the Claude Help Center, in the article called "Point of Contact for Authorities and Regulators." Anthropic has named this mailbox its Designated Point of Contact for Authorities and Regulators. People who are not writing as a government authority or regulator have other routes and should not use it.